The "write every instruction yourself" guardrail makes the builder the author of all instructions in a non-promptable Claude Platform offering, that is, an offering with limits its product enforces. It rules out three things for end customers: changing the system prompt, choosing Claude's tools, and adding "custom instructions." None of the three may be offered, even as an optional feature.